**Q: I had a prompt changed in "Ship Your First Managed Agent", but my open chat behaves the same. I think I need a fresh session. Is that it?**

Yes. According to the workshop's `AGENTS.md`, in Anthropic's anthropics/cwc-workshops repository, sessions already running keep what they started with, so you have to start a new session to see a change.

The edit itself takes effect on the next dashboard rerun or `check.py` run, and each kind of edit produces something different in Claude Managed Agents. A changed prompt becomes a new agent version. A changed skill folder becomes a new skill version. A changed `memory-seed/` directory becomes a freshly seeded memory store. Rerun the dashboard or the check, then open a new session.